**Deciding by how long the tools take**

An indie developer maintains two agents on Claude Managed Agents for a mobile fitness app. One deploys the backend, a job of several minutes, and she wants it to write the release note during that wait. The other looks up workout records, and every lookup is quick.

Tool duration settles the choice. The deploy agent suits async tools, a beta feature on select models that lets the agent carry on working and replying while its calls run. She creates those sessions with `async_tools` set to `{"type": "enabled"}` and the beta header `managed-agents-2026-04-01`. Because a deploy is a risky step, safe use of async tools deserves her attention before she builds.

The lookup agent should stay as it is. When all of an agent's tool calls are short, a session without async tools is simpler.